`/charger-report` is a command in the Monta plugin for Claude, the marketplace plugin for operating EV charging infrastructure through the Monta API. It pulls the Monta charger report for a team and a period, then summarises it. That report shows sessions and kWh (kilowatt-hours of energy) for each charge point.